**`user.define_outcome` and `eager_input_streaming` in a Claude Code skill**

Managed Agents work aimed at producing a deliverable was started with `user.define_outcome` after Claude Code's September 14, 2026 update, and custom tools that stream had `eager_input_streaming` enabled. Both practices came from one change in Claude Code 2.1.271, which revised a skill that ships with the product. That bundled skill is named `claude-api`.